Scanning only tool inputs can miss text that Claude exchanged with a connector. Some organizations have Claude able to route such text through a file, so it is not written into the conversation itself. Compliance API remote session transcripts (Claude Enterprise only) normally carry it later, which is why results need scanning too, while local session transcripts lack it. The place to look is the extra `text` entries at the end of the `tool_result` block.